No more Transcripts or Safety Case files arrive in your bucket from a workspace once its two Admin API storage fields both have type `internal`. Those fields are `transcripts_storage` and `safeguards_storage`. The latter also decides whether the workspace stays in the Enterprise Frontier Safeguards (EFS) beta: on `internal`, the workspace leaves EFS. Its new Sealed Safety Data then goes to Anthropic-managed storage instead of the customer-owned bucket after the change has taken effect, unless the workspace goes back to Legacy ZDR (Legacy Zero Data Retention).